Keeping a community's trust is the stated purpose of four protections that Anthropic names for nonprofit customers. Decisions remain with the organization's team, data is not used for training by default, permissions are advanced, and the offering provides security compliance. Anthropic makes these claims about Claude for Nonprofits, its offering for nonprofit organizations, on the product's page.